Marisol is the senior engineer responsible for an agent that drafts replies for a furniture retailer's support desk. Her day covers everything technical: rotating keys, watching spend, storing credentials, looking into what happened during a run, and pulling down output.

The Developer role in the Claude Console covers that whole range. A Developer can use the playground and Claude Code, manage API keys and webhook endpoints, view usage and cost data, manage vaults and credentials, view session traces, download files, and view MCP tunnels. Some actions sit with the Admin role instead: managing users and role assignments, sending events to active (non-archived) sessions, and creating MCP tunnels. If Marisol doesn't need those, an Admin can assign her Developer and keep administrative control elsewhere.